**Two roles pattern (Zoom Cobrowse SDK)**

The two roles pattern is the customer-versus-agent architecture of the Zoom Cobrowse SDK, Zoom's toolkit for collaborative browsing on the web. The `zoom-cobrowse-sdk` skill describes it as a core concept and gives each side a numeric value: the customer uses `role_type=1`, and the agent uses `role_type=2`. That skill belongs to the partner-built Zoom plugin for Claude in the GitHub repository anthropics/knowledge-work-plugins, and it explains the pattern in the file `concepts/two-roles-pattern.md`.